After years covering companies as a research analyst, a man considering a career change asks whether an AI company would have any use for someone who knows the desk but doesn't train models.

At Rogo, an AI platform built for finance, people with that background have a defined role. Head of Product Strib Walker told Anthropic that Rogo has an entire team of former bankers, investors, and research analysts embedded alongside its AI researchers and engineers. The purpose is to close the gap between output that looks right and output that is actually right. The two groups work together in four areas: model evaluation, prompting, artifact pipelines (which produce outputs such as decks and financial models), and workflow design. Walker described the collaboration as mapping how the work is actually done on the desk onto what frontier models like Claude can do.